Images and documents for Claude can start out as raw bytes, a URL, base64 data, or a previously uploaded file, and the beta Anthropic Rust SDK accepts all four. PNG bytes read from disk go to `ImageBlockParam::from_bytes(bytes, Base64ImageSourceMediaType::Png)`. A hosted image uses `ImageBlockParam::from_url(url)`. Base64-encoded PNG data fits `ImageBlockParam::from_base64(data, Base64ImageSourceMediaType::Png)`. For a document that has already been uploaded, pass its file ID, as in `DocumentBlockParam::from_file_id("file_abc123")`.